One way to improve an application's observability is to compare its codebase with the data that Honeycomb actually receives. The Honeycomb plugin for Claude has an agent intended for users who want that analysis, and it scans the code autonomously as part of the work. That agent is called `instrumentation-advisor`.